No hand-built mapping table is needed to connect Claude API spend with token counts in the Usage and Cost Analytics API. Rows from `GET /v1/organizations/analytics/usage` hold fields such as `uncached_input_tokens`, `cache_read_input_tokens` and `output_tokens`. The cost endpoint, `GET /v1/organizations/analytics/cost`, can label its rows with those same field names, so the amount labeled `output_tokens` is divided by the `output_tokens` count for the same model, tier and date range. The labels appear when the cost read is grouped by `token_type`.